**How a plugin stops and resumes following its marketplace's default**

A plugin that has been following its marketplace's default installation setting stops doing so as soon as an explicit value is written for the whole organization. Marking it `not_available` is one such write. To have it follow the default again, delete the explicit value. In the Claude Enterprise Plugins API, both actions apply to the plugin's organization-wide installation setting, which is written with `POST` and removed with `DELETE` on `/v1/organizations/plugins/{plugin_id}/installation_settings/{target}`.